The anthropics/claude-ai-mcp repository on GitHub describes its own role in the Scope part of its security policy, SECURITY.md: "This repository is for announcements and community feedback about MCP integration in Claude.ai." MCP stands for Model Context Protocol. The description names two uses, announcements and community feedback, and one subject for both, which is the integration of MCP in Claude.ai.